The Usage page of the Claude Console (platform.claude.com/usage) is driven by four selections:

1. Select a Workspace, or choose "All Workspaces".
2. Select a model, or choose "All Models".
3. Choose a month, or narrow to a specific month/day.
4. Select an API key, or view data for all keys.

After these choices, the chart and the statistics update to match. Developer, Billing, and Admin users have access to the page.